A subtitle cleanup agent reads caption files one after another and sometimes checks the spelling of a name online. The developer wants trimming to begin early, spare the latest few steps, remove a decent chunk each time and leave the spelling lookups alone.

Each wish maps to an option of tool result clearing, a context editing strategy in beta on the Claude API. Pass this to `client.beta.messages.create(...)` in the Python SDK:

```python
betas=["context-management-2025-06-27"],
context_management={
    "edits": [
        {
            "type": "clear_tool_uses_20250919",
            "trigger": {"type": "input_tokens", "value": 30000},
            "keep": {"type": "tool_uses", "value": 3},
            "clear_at_least": {"type": "input_tokens", "value": 5000},
            "exclude_tools": ["web_search"],
        }
    ]
},
```

`trigger` is the threshold that starts clearing, here 30,000 input tokens. `keep` is how many tool uses survive, and the optional `clear_at_least` is the minimum number of tokens removed. `exclude_tools` shields the named tools. A tool call answered with `status: "running"` is never cleared, and neither are its results.